**Auto mode and destructive commands in Claude Code**

Auto mode in Claude Code gained new safety blocks in version 2.1.183 (June 19, 2026). It began blocking `git reset --hard`, `git checkout -- .`, `git clean -fd` and `git stash drop` when the user had not asked to discard local work. `git commit --amend` became blocked when the commit was not made by the agent in the current session. The infrastructure commands `terraform destroy`, `pulumi destroy` and `cdk destroy` became blocked unless the user had asked for the specific stack.